When a project lives on a dev box or a personal VM rather than on the computer in front of the developer, Claude Code can work on it where it sits, provided the developer can log in to that remote machine over SSH. Prompts are sent from the desktop app, while edits and commands run on the remote host. This arrangement is an SSH session, Claude Code's SSH execution environment.